Enterprise Frontier Safeguards (EFS) stays unavailable to a company until Anthropic approves it. On Claude Platform, Claude Platform on AWS, and Claude Models on Google Cloud (Anthropic managed), the company seeks that approval in the Verification Portal, Anthropic's site for applying to programs. The program, which is in beta, serves established organizations that Anthropic can verify from public records. Review can take several weeks.